Tag carryover is the normal result of upgrading a classic claude.ai project to the new projects experience: the upgraded project normally gets the classic project's tags. An exception depends on the date. Projects upgraded on or before November 30, 2026, might need their tags added again, for which the project tag endpoints (beta) take the upgraded project's ID.